Build the new install, then retire the old one: that is how an MCP tunnel in Claude Enterprise moves to a different certificate option. Normally the old install keeps running until the new one passes the setup page's tool call test. It comes down sooner only if three certificate authority (CA) conditions all hold: the new install's CA isn't on the tunnel yet, the tunnel's second CA serves another install, and the old install's CA is shared only with added hosts, if at all. This two-phase replacement is the certificate option change.